Start date, stop date, severity, relationship, expectedness, outcome and duration are examples of what a protocol may report for each adverse event (AE). The protocol also explains its AE coding (for instance, the Medical Dictionary for Regulatory Activities, MedDRA), its counting rule (for instance, once per participant for each AE) and its presentation (for instance, severity, frequency and relationship to study intervention, grouped by System Organ Class and preferred term). Section 9.4.4, Safety Analyses, lays this out in the FDA clinical protocol template of Anthropic's anthropics/healthcare clinical-trial-protocol skill.